**My handler accumulates deltas per block, yet the `fallback` block always comes out empty. Why?**

There are no deltas to accumulate for that block type. In a Claude API stream using server-side fallback (beta, header `server-side-fallback-2026-07-01`), the `fallback` block marks the point where another model takes over a refused request. Everything it holds, namely `from`, `to` and `trigger`, is in its `content_block_start` event, and `content_block_stop` comes straight after.

Read the block at the moment it opens. With the Python SDK:

```python
for event in stream:
    if event.type == "content_block_start":
        block = event.content_block
        if block.type == "fallback":
            print("handover to", block.to.model)
```

Code that waits for a `content_block_delta` on this block will miss the handover entirely.